A cleanup script in a cloud-inventory dashboard merges rows that look like duplicates. After its latest run, everything Amazon-related for Claude collapsed into one row labeled "Bedrock", and a customer wrote in to say that the service she uses had vanished from the view.

She uses Claude Platform on AWS, which is a platform in its own right. Anthropic names it separately from Amazon Bedrock and from Amazon Bedrock (bedrock-runtime), so AWS accounts for three distinct entries. Claude Platform on AWS supports the Messages API, Claude's direct prompting interface, with the status Available for all models.

The merge probably seemed harmless because that status matches across the three, yet a matching status does not turn them into one platform. The developer should exempt these names from the duplicate check and restore three rows, one labeled exactly "Claude Platform on AWS".